**Supported distributions for Claude Desktop on Linux (beta)**

The Linux beta of the Claude desktop app supports Debian-based distributions only: Ubuntu 22.04 or later, or Debian 12 or later, on x86_64 or arm64. Fedora and RHEL aren't supported yet. Other Debian-based distributions that meet the requirements may work, though they aren't officially tested. On a distribution that isn't Debian-based, run the Claude Code CLI (the command-line version of Claude Code) instead of the desktop app.